Strategic, Reputational and Security are the last three of the six risk categories listed by the risk-assessment skill in Anthropic's Operations plugin. Strategic risk covers market changes, competitive threats and technology shifts. Reputational risk covers customer impact, public perception and partner relationships. Security risk covers data breaches, access control failures and third-party vulnerabilities. The other three categories are Operational, Financial and Compliance.